**Q: I saved a Claude Code session ID a couple of months ago. I pasted it exactly, same laptop, and got "No conversation found with session ID". Aren't sessions kept forever?**

No. Claude Code removes session transcripts after a retention period, which is 30 days by default. A session from two months ago has likely passed that default, and once its transcript is deleted, `claude --resume <session-id>` has nothing to match. It then shows `No conversation found with session ID: <session-id>` and exits with code 1.

To see whether an interactive session is still available, run `claude --resume` with no ID and press `Ctrl+A` to widen the session picker to every project on the machine.